`GET /api/v2/attachments/{id}` returns the metadata of a Confluence attachment, including `downloadLink` / `_links.download`. Those links are relative to the `/wiki` root, so `${CONFLUENCE_BASE}` (the site's `/wiki` root URL) must be prepended; the confluence-api skill in Anthropic's claude-tag-plugins repository also notes that such ad-hoc `/download/attachments/...` URLs are deprecated. The collection endpoint lists every attachment you can see, with params that include `mediaType`, `filename` and `status`. `DELETE` moves an attachment to trash and takes a `purge` param.

```
GET    /api/v2/attachments
GET    /api/v2/attachments/{id}
DELETE /api/v2/attachments/{id}
```